**`/effort ultracode` didn't stick**

*Ran `/effort ultracode` in Claude Code yesterday. Today it's off, and nothing was saved to settings.json. Bug?*

It's working as designed. Ultracode is the mode in which Claude plans a workflow for each substantive task unprompted, and `/effort ultracode` enables it for the current session only. Claude Code reads the `ultracode` settings key but never writes it, so add `"ultracode": true` yourself if sessions should start that way.

Two more per-session controls exist. `/effort ultracode off` disables it for one session when the key is `true`, and that form needs Claude Code v2.1.284 or later. The `--effort ultracode` flag turns it on for one session, at `xhigh` effort. Workflow planning still requires dynamic workflows enabled for you and a model that supports `xhigh`.